Upstream IP validation is the SSRF (server-side request forgery) protection built into the proxy of an MCP tunnel on Claude Platform. By default, the proxy dials an upstream MCP server only if its address falls in one of the RFC1918 private ranges: `10.0.0.0/8`, `172.16.0.0/12`, or `192.168.0.0/16`. An upstream hostname resolving outside them produces `IP validation failed: <ip> is not a private address` in the proxy log. MCP tunnels are in research preview.